BrowseComp is a benchmark that tests the ability of agents to browse the web. Anthropic reported in its April 2026 agent harness article that giving Opus 4.6 the ability to filter its own tool outputs brought accuracy on BrowseComp from 45.3% to 61.6%. The article presented this as an example of strong performance on a non-coding evaluation when Claude writes code to orchestrate its tool calls.